**I assume that with the Control Plane plugin, Claude writes the code first and the database gets sorted out afterwards. Is that how it goes?**

The order is the reverse for apps that hold data. The Control Plane listing on the Claude marketplace says that when an app keeps records, files, or sign-ins, the plugin plans the database, the storage, and the sign-in with you before writing any code. You take part in that planning. The listing attaches this planning step specifically to apps that keep records, files, or sign-ins.